# Worked example: matching one XAF feature to Dx Xaf skills

Suppose a developer is adding orders and order lines to an application built on DevExpress XAF (eXpressApp Framework). The Dx Xaf plugin from the Claude marketplace has a skill whose description matches each part of the job.

1. **Define the classes.** An order has many lines, so the developer needs two persistent classes and a one-to-many relationship. `devexpress-xaf-business-model` is meant for this work. It designs business model classes with either EF Core or XPO, also handles many-to-many and aggregated relationships, and is used when applying data annotations.

2. **Save and change orders.** Creating, reading, updating and deleting objects, known as CRUD, falls to `devexpress-xaf-business-logic`, which works with `IObjectSpace`. The same skill applies when the developer calls `CommitChanges` or handles ObjectSpace events such as `Committing` and `Committed`.

3. **Add user interaction.** An Action that users run on an order is a matter for `devexpress-xaf-controllers`, the skill on Controllers and Actions for UI logic. Its coverage takes in `ViewController`, `ObjectViewController<ViewType,ObjectType>`, `WindowController`, and lifecycle stages including `Activated` and `Deactivated`.

4. **Style the screen dynamically.** To recolor, disable or hide an element, the developer turns to `devexpress-xaf-appearance`, the skill for XAF's Conditional Appearance module. Through `AppearanceAttribute`, five things can be controlled on UI elements: `FontColor`, `BackColor`, `FontStyle`, `Enabled` and `Visibility`. `AppearanceItemType` is part of this skill's coverage as well.